**Briefing: what the CourtListener plugin does and which tools it lists**

*Operator.* Free Law Project built the CourtListener plugin for Claude and operates it. It is a nonprofit with 501(c)(3) status whose stated dedication is to making the law broadly accessible.

*Functions.* Users of the plugin can search case law from U.S. federal and state courts and pull the full metadata for a case. They can also extract legal citations, check those citations against a canonical database, and arrange alerts for new opinions or for updates to a docket, which is the record of proceedings in a case.

*Finding and retrieving.* Of the 14 tools named in the plugin's Claude marketplace listing, seven serve search and data retrieval:

- `search`
- `get_endpoint_schema`
- `call_endpoint`
- `get_endpoint_item`
- `get_choices`
- `get_counts`
- `get_more_results`

*Monitoring.* Four more tools handle alerts, divided between two alert types. A search alert is set up with `create_search_alert` and removed with `delete_search_alert`. A docket alert is started with `subscribe_to_docket_alert` and ended with `unsubscribe_from_docket_alert`. Each type thus has one tool to turn it on and another to turn it off.

*How the pieces relate.* The retrieval tools correspond to looking up case law and case metadata that CourtListener holds, whereas the alert tools correspond to keeping track of new opinions and docket updates.